**Q: I've built the loop where I execute a tool and send back a `tool_result`. I figure web search works the same way, right?**

Don't assume so. The Claude API has two types of tools, client tools and server tools, and either can appear in the `tools` parameter, including in the `params` of a Message Batch request. The loop you built describes client tools: the model returns a `tool_use` content block, you run the tool with the generated input, and you optionally return a `tool_result` block.

The web search tool is a server tool. Each server tool has its own behavior, described in its individual documentation, so read the documentation for the particular server tool you plan to use instead of carrying over the client tool flow.